`AnthropicRulesTest.kt` holds the tests for `anthropic-java-detekt-rules`, the module of custom detekt rules in the anthropics/anthropic-sdk-java repository. Adding a test there is the last of the five steps for adding a rule. When the rule under test carries the `@RequiresTypeResolution` annotation, its test uses `compileAndLintWithContext`, called with `env` as the first argument:

```kotlin
compileAndLintWithContext(env, ...)
```